**Q: I built against an experimental MCP extension, pulled the latest main, and everything broke. No warning, no deprecation period. Is that allowed?**

Yes, it is. SEP-3392 (created 2026-09-25) treats an Experimental Model Context Protocol extension as a prototype. Its Extension Maintainers MAY merge any change, breaking ones included, with no notice, no deprecation and no Core Maintainer review. As an implementer you MUST NOT expect two revisions of the extension to be compatible, and you SHOULD pin to a tag or commit instead of tracking a moving branch. The extension can also go away entirely: Core Maintainers can archive an Experimental extension, or a whole `experimental-ext-<name>` repository, at any time.